**Retrying after a dropped stream in a message thread**

A streamed continue request can lose its connection before `message_stop`. With Claude message threads (a Messages API beta that holds the conversation on the server, header `message-threads-2026-08-12`), the first step is to send that continue request again. The retry may get a 400 saying the `id` was already used. Because the client never got the response that followed it, the way forward is to resend the entire conversation as a create request. A client that does hold the later response simply continues from that `id`. The `error_code` here is `thread_already_continued`.